Tearsheets is a skill in the S&P Global Plugin, a partner-built plugin in Anthropic's anthropics/financial-services repository. It generates a formatted company tearsheet of one to two pages as a Word document, populated with live data from S&P Capital IQ. The skill requires an S&P Global LLM-ready API subscription. The plugin's README gives this example prompt: "Generate a business development tearsheet for Palantir."